The `scribe` skill of the partner-built Zoom plugin (anthropics/knowledge-work-plugins), which covers Zoom AI Services Scribe, hands certain needs on to sibling skills in the same plugin. Hardening of webhook verification goes to `webhooks`, real-time live transcript or media goes to `rtms`, and routing across products goes to `general`. The chaining entries are written as:

```
Webhook verification hardening -> [../webhooks/SKILL.md]
Real-time live transcript/media -> [../rtms/SKILL.md]
Cross-product routing -> [../general/SKILL.md]
```